# Team Memo: Checking Whether Claude Really Adapts to an Audience

**Subject:** a quick versatility test before we use Claude for business writing

**Background.** Claude is a large language model and a form of generative AI. Unlike AI that just analyzes existing data, generative AI creates new content, so the thing we need to evaluate is the quality of what it writes for us. The current strengths of generative AI include versatility across tasks, conversational flow, and the ability to connect to external tools. This memo covers the first of those, versatility.

**The test.** Choose a topic from our own business that you know thoroughly. Ask Claude to explain it three different ways within one response. A prompt along these lines works:

> Explain this topic three ways in a single response: once for a customer who knows nothing about our service, once for a potential business partner, and once for a new employee we're onboarding.

**What to look for.** Read the three versions against each other and answer two questions:

- Did the shifts in audience actually land, or did only the vocabulary change from one version to the next?
- Which of the three versions was strongest?

**What to record.** Write down what you noticed as soon as the chat ends. The same test works with any AI assistant, so anyone who prefers a different tool can run it unchanged.